Organizing items and handling comments are two separate kinds of work, and each has its own tools. For organizing, Claude has `documents_create_folder`, `documents_move_item` and `documents_rename_item`. For comments and mentions, it has `documents_create_comment`, `documents_get_comments`, `documents_reply_to_comment` and `documents_resolve_mention`. These seven tools come with the Productboard connector, which gives Claude direct access to data in the Productboard product management platform.